Halfway through the dinner rush, a restaurant's ordering assistant says it has no way to check ingredient stock. The stock system's MCP server had restarted earlier and refused connections for a minute, but it has been healthy since. The developer keeps sending follow-up messages in the same conversation, expecting the tools to come back.

Waiting may not help on a self-hosted Claude Managed Agents server, because some failed MCP connections aren't retried there. When a session is missing its MCP tools after such a failure, a new session might be needed to get them back. For the restaurant, the practical response is to confirm that the stock system's MCP server is reachable and then create a fresh session for the agent. The client code can do the same whenever the assistant's MCP tools have gone missing.